**Q: I assumed the Claude Desktop zip export was a full clone of my setup, so I'd be signed in and my connectors would just work on the new machine. Is that how it goes?**

Not quite. The zip export in Claude Desktop connected to Claude for Government leaves some data behind on the old computer. Sign-ins don't travel, and neither do connectors, which are what let Claude reach another service. Folders you added to a project or task also stay put. Those are examples rather than a complete list.

With **Import as my own**, you do get your conversations, their files, and Claude's memory, plus saved skills, uploaded plugins, and scheduled tasks, turned off, if your organization allows them.